`BetaAnalyticsOrder` sets the sort direction in the beta organization Analytics API of the Claude platform and is either `"asc"` or `"desc"`. It applies to `order_by`, or to the endpoint's default sort field when `order_by` is omitted. Its default depends on what is being sorted: `asc` for the endpoint's sort column, and `desc` when `order_by` names a metric, which makes the result a top-N ranking.

```
BetaAnalyticsOrder = "asc" or "desc"
```